**Q: A faint line appeared in my Claude Code conversation with a message from another session, cut off with "…". Did Claude only get that fragment?**

Claude got all of it. Claude Code displays an incoming cross-session message (text sent by the Claude in another of your sessions) as a dim one-line preview that stays in the conversation afterward. The preview holds the sender's name and the message's first line, cut with `…` when that line is long. It looks like this:

```text
› Message from @api-worker: Schema migration finished (ctrl+o to expand)
```

The shortening affects only your display. Claude reads the full message whether or not you expand the preview.